An adjuster asks Samir, the developer behind an insurer's claims portal, where the finished report from an agent run on AWS ended up. Until now Samir has been guessing bucket folders by hand.

The session record lists its storage. Get Session (Amazon Bedrock), a beta Claude API endpoint, retrieves a Managed Agents session with `GET /anthropic/v1/sessions/{session_id}`, and the sample response's `resources` array holds one `s3_mount` resource:

```json
{
  "id": "sesrsc_011CZkZB2nPq8yVxKdE4wQ1b",
  "created_at": "2026-03-15T10:00:00Z",
  "description": "The finished claim report",
  "instructions": null,
  "is_output": true,
  "mount_as": "read_write",
  "mount_path": "/mnt/outputs",
  "region": "us-east-1",
  "s3_uri": "s3://acme-agents/outputs/sesn_011CZkZAtmR3yMPDzynEDxu7/",
  "type": "s3_mount",
  "updated_at": "2026-03-15T10:00:00Z"
}
```

The sample's resource `id` has the prefix `sesrsc_`. The entry pairs an S3 location, given by `s3_uri` and `region`, with the `mount_path` `/mnt/outputs`, mounted as `read_write`. Samir looks for the entry whose `is_output` is `true` and reads its `s3_uri`.